**`Failed to authenticate: OAuth session expired and could not be refreshed`**

Claude Code prints a message beginning with this text in non-interactive mode (the `-p` flag) and in the Agent SDK. It means the saved claude.ai login expired and the attempt to renew it failed because the OAuth service rejected the stored refresh token.

```text
Failed to authenticate: OAuth session expired and could not be refreshed
```

The structured error code that accompanies it is `authentication_failed`. The quoted text is only the start of the message, so more words can follow it.